Knowledge of what counts as a history edit on Claude Fable 5.1 stays valid on two newer models. The same changes invalidate replayed `thinking` blocks, a model switch alone still isn't an edit, and explicit `"error"` or `"drop_block"` modes act as before. Just one assumption has to go: that omitting `prefix_mismatch_behavior` can record a failure without blocking the call. That record-only path is absent, and the Claude API returns a 400 for every account, on Claude Fable 5.2 and Claude Mythos 5.2.